A mobile-games publisher joins Claude's GitHub access history to its project catalog by repository name. The join drops rows: some names no longer match, and some removals have no name at all.

GitHub IDs are the dependable key. In the `github_access_changes` items of Claude Tag's `ccr_agent_proxy_profile_updated` event, which the Activity Feed records when a Bundle's repositories change, a name can be out of date. Join on `repo_ids_added` and `repo_ids_removed` rather than `repos_added` and `repos_removed`.

Removed repositories appear only by ID in two cases:

* The change was made with the Claude Tag API (beta, Claude Enterprise organizations only) and the organization stores data outside the US.
* The organization uses, might use, or couldn't be checked for a customer-managed encryption key.

Adding a GitHub ID column to the catalog fixes the join and lets reports display the catalog's own current name.